**Composer packages behind Claude spans in PHP**

Three Composer packages cover a PHP application that starts with no OpenTelemetry SDK and wants spans for Claude calls printed to the console. `open-telemetry/sdk` brings the OpenTelemetry SDK with a console exporter, and it can be skipped if the application uses that SDK already. The other two, installed in a single command, are `guzzlehttp/guzzle:^7` and the Anthropic PHP SDK, `anthropic-ai/sdk`.

```bash
composer require "anthropic-ai/sdk" "guzzlehttp/guzzle:^7"
composer require open-telemetry/sdk
```